A designer has ideas for a tangled part of her company's product but never touches it, afraid that one change will break something else. She asks whether any product leader has told people like her to go ahead. Yoav Orlev, Head of Product at the vibe-coding platform Base44, did, according to Anthropic's July 2026 customer story. Knowing that the team could trust Claude Fable 5 with complex tasks, he began encouraging product managers and designers to build in parts of the platform they had previously been unwilling to touch for fear of breaking anything. "Fable has given us the confidence to make bolder moves with the business," Orlev said. He added: "It's bringing the product to a whole new area and possibilities that before that we were, I would say, scared to do."